**`createFastAsr`, the synchronous Scribe operation**

`createFastAsr` is the operation ID of the synchronous Scribe endpoint in the Zoom AI Services API, summarized as "Scribe (Synchronous)".

```
POST /aiservices/scribe/transcribe
```

It is one of six Scribe operations in the AI Services reference of the Zoom plugin, a partner-built Claude plugin in Anthropic's knowledge-work-plugins repository. The other five sit under `/aiservices/scribe/jobs` and handle batch jobs: listing, submitting, getting status, cancelling and listing a job's files.